Amazon Bedrock was the single exception to a breaking change for computer use that came with Claude Fable 5.2 (`claude-fable-5-2`) and Claude Mythos 5.2 (`claude-mythos-5-2`) on November 9, 2026. On all other platforms, these models answered the earlier tool with a 400 error. Code written for Claude Fable 5.1 therefore needed the computer use toolset in place of that earlier tool, which is named `computer_20251124`.